**`~/Library/Caches/claude-hostloop-plugins/` and `~/Library/Logs/Claude-3p/`**

`~/Library/Caches/claude-hostloop-plugins/` holds copies of plugins for Claude Desktop on third-party (3P) on macOS, and `~/Library/Logs/Claude-3p/` holds the app's logs. A full reset of a Mac's 3P state deletes that plugin folder and those logs, in addition to the application-data directory and the `~/Claude/` user-files folder.